Creative images, creative videos, editorial images and editorial videos each have a search tool of their own when Claude looks through the Getty Images library. Creative content is covered by `search_for_creative_images_by_phrase` and `search_for_creative_videos_by_phrase`. For editorial content the pair is `search_for_editorial_images_by_phrase` and `search_for_editorial_videos_by_phrase`. Together these make up the four search tools of the Getty Images MCP server.